**Parallel tool calls and when they don't happen**

Parallel tool calls are multiple tool requests that Claude makes within one assistant turn on the Claude API. Current Claude models usually make them unprompted when a request clearly needs more than one tool; `claude-sonnet-5-5` did so in the recorded weather-and-time run of a Claude Cookbook recipe published March 5, 2025. The behavior is not certain. On other prompts or models, the first response may hold a single call, with the second arriving only after the client returns the first result. Every such call adds a request/response round trip.